The Theme setting in the Claude app has three values: System, Light, and Dark. It is the control for switching the app between light and dark mode, and you set it by selecting one of those values next to the Theme label. Theme appears on Settings > Appearance, or on Settings > General for anyone using the older Settings layout.